A freelance developer named Tomás learns poorly from explanations alone. When he reads about a protocol feature, he wants a guided pass through it right afterward. He is studying the Model Context Protocol (MCP) and wants material on sampling, on logging and progress updates, and on roots.

Claude Academy's course "Model Context Protocol: Advanced Topics" pairs its topics this way in the section called "Core MCP features". The section covers three topics, and a walkthrough lesson comes directly after each one. The order is:

1. Sampling
2. Sampling walkthrough
3. Log and progress notifications
4. Notifications walkthrough
5. Roots
6. Roots walkthrough

Tomás can take each pair together, starting with the topic lesson and continuing into its walkthrough before he moves to the next topic.